**Text or thinking before a tool call**

Output from a Claude API agent running `claude-opus-5-6` with adaptive thinking and tools can look like this, with each line labeled by block type (the wording is an illustration):

```text
[text] I'll start with the product record.
[tool_use] MUG-7
```

The first line announces what Claude is about to do and comes from a `text` block. A similar announcement can land under a thinking label instead. That happens when the note before the call is a progress update.